**`/commit-push-pr` and sandbox IPv6 rules in Claude Code 2.1.229**

`/commit-push-pr`, a Claude Code slash command that runs git and gh commands, stopped auto-approving those carrying dangerous flags in version 2.1.229. The flags include `--force`, `--amend` and `--no-verify`, among others. The sandbox was tightened in that release as well. IPv6 literals in network domain lists are now bracketed:

```
[::1]:443
```

Ambiguous spellings are enforced fail-closed, and `/doctor` flags them.